**Q: Claude 4 models have a huge context window, so isn't context management a non-issue?**

The window is large but finite. The Claude Cookbook notebook "Memory & context management with Claude Sonnet 4.6" (published May 22, 2025) gives it as 200k tokens for the Claude 4 family and names four challenges that remain:

- **Context limits:** long conversations or complex tasks can exceed the available context.
- **Computational cost:** processing large contexts is expensive, because attention mechanisms scale quadratically.
- **Repeated patterns:** similar tasks across conversations require re-explaining context every time.
- **Information loss:** earlier important information gets lost when the context fills up.

The notebook responds with the memory tool (`memory_20250818`), for learning across conversations, and context editing, which automatically manages context in long sessions.